While testing an article archive, QA analyst Noor finds a record whose word count is a piece of text although the tool's schema expects a number. Parsing raised no error, and the team never changed the default streaming settings for the tool that Claude calls to save articles.

Default tool streaming in the Anthropic API offers a possible explanation. Without fine-grained tool calling, the API validates each top-level key-value pair of the tool arguments before sending it. When the arguments contain invalid JSON, such as `"word_count": undefined`, this validation catches the error and may wrap the problematic value in a string. That string might not match the expected schema.

Noor can ask the developers to check value types after parsing. Enabling fine-grained tool calling with `eager_input_streaming` set to `True` would disable the validation, and their code would then have to handle the invalid JSON itself.